# Anatomy of a cost report response

The Claude API endpoint `GET /v1/organizations/analytics/cost_report` is a legacy report for organizations on a Claude Enterprise plan, called with a `read:analytics` API key. New integrations should use `GET /v1/organizations/analytics/cost`. The legacy endpoint's 200 response has three layers.

**The envelope.** The outer JSON object has five fields. `data` holds the report, `data_refreshed_at` gives the newest data refresh that the request reads, `has_more` and `next_page` drive pagination, and `organization_id` identifies the organization.

**The time buckets.** A time bucket is one interval of the requested range, and every entry of `data` is one of them. It has an inclusive `starting_at` timestamp, an exclusive `ending_at` timestamp and a `results` array of cost rows. Intervals without data still appear, with an empty `results` list.

**The rows.** Four fields describe quantity. `amount` (post-discount, pre-credit) and `list_amount` (pre-discount) are fractional cents encoded as JSON strings, not numbers. `currency` is currently always `"USD"`. `requests` is a number, except that it is null when `group_by` includes `cost_type` or `token_type`, since the count has no per-component attribution.

Eleven further fields are dimensions, the attributes that a bucket can be broken down by: `claude_tag_category`, `claude_tag_user_id`, `context_window`, `cost_type`, `inference_geo`, `model`, `product`, `rbac_group_id`, `slack_channel_id`, `speed` and `token_type`. A dimension stays null unless the request names it in `group_by[]`. An ungrouped request therefore returns at most one row per bucket, with all eleven null. Grouping does not guarantee a value either. For example, `model` can be null on grouped code execution rows, and `token_type` is filled only on rows where `cost_type=tokens`.